A physics lab instructor, Mr. Osei, wants Claude to check student answers involving angles and roots. He plans to copy a ready-made example calculator rather than write one.

The calculator in the Claude Cookbook "Tool evaluation" notebook (September 10, 2025) is too limited for this job as it stands. It evaluates a Python expression with the builtins removed:

```python
result = eval(expression, {"__builtins__": {}}, {})
```

It does not support `round()`, `int()`, `floor()`, `cos()`, `sin()`, `sqrt()` or the `math` module. In the sample run, `claude-sonnet-4-6` hit these gaps and recommended adding common trigonometric, rounding and square root functions, or a library like Python's `math` module.

Mr. Osei needs a tool that includes those functions. The notebook also warns that its `eval` is for demonstration, and that production code should use a safer alternative such as a math expression parser.